Diego's teammates announce finished work in many ways. One says it's ready to ship, another says it looks done. Writing a Claude Code agent for his mobile app team, he has drafted a separate bullet for each wording.

The agent triggering guide in the plugin-dev plugin (anthropics/claude-plugins-official) recommends against that. Phrasing variation belongs in prose inside a single scenario, in a form like "any phrasing — 'ready to ship', 'looks done'", rather than in multiple near-duplicate scenarios. A scenario is a bullet in the agent's "When to invoke" section, and the guide caps these at 5 because more bloats the body without adding routing signal. Diego collapses his bullets into one, following the guide's example:

```markdown
**Pre-PR sanity check.** The user signals (in any phrasing — "ready to open a PR", "I think we're done here", "let's ship this") that they're about to open a pull request.
```